The IT manager of an architecture studio has a gateway ready, a small service that Claude Tag agents will call to reach the studio's project system. He assumes he must open a ticket with Anthropic to get it hooked up, and he is unsure whether his own account is allowed to do it.

No ticket is needed. According to the README of anthropics/claude-tag-wif-gateway-sample, gateways are connected in Claude Tag admin settings with no Anthropic involvement. Two kinds of people can make the connection: an organization Owner, or an admin with full Claude Tag management permission. If the manager holds neither role, he needs a colleague who does.

The README also says that Federated cloud access, the Claude Tag feature that gateway connections belong to, is in public beta.